# Questions and answers: missing rates in Claude for Manufacturing

**What is Claude for Manufacturing?**
It is a twelve-skill plugin in Anthropic's `claude-plugins-official` repository on GitHub, built for jobs such as quoting make-to-order work, writing nonconformances and 8Ds, diagnosing breakdowns and reporting morning numbers. The README calls it a reference implementation, provided as is without warranty, not actively maintained or monitored, and closed to contributions.

**Why does a missing rate matter so much?**
The quoting skill, `quote-build`, blocks any line fed by a missing rate. Before `shared/secret-config.md` existed, `onboarding`, `quote-build` and `daily-production-report` all carried a rule to keep rates in secret storage, but nothing implemented it. No rate could really be stored, so labor and burden (overhead) would have blocked every quote.

**What is the strictest way to supply a rate?**
An environment variable such as `MFG_LABOR_RATE` is the stricter of the plugin's two routes, the other being the plant's rates page. The running session can read the value, yet it is not a file in the repository. A variable wins whenever it is set. The plugin uses this same mechanism elsewhere: `.mcp.json` takes connector settings like `${FUSION_MCP_PORT}` this way, and custom connectors take their credentials this way.

**What is a skill told to do when a rate exists nowhere?**
It blocks the line and tells the user three things: which rate is missing, which lines are blocked, and both ways of setting it. For labor, the user can say "update our labour rate", which records the value on the plant's rates page, or set `MFG_LABOR_RATE`.

**Is the question repeated on later jobs?**
No. The plugin specifies that the rate is asked for once, and after a yes it is saved to the rates page and not requested again.